**Did Claude replace StubHub's human support agents?**

Anthropic's StubHub case study describes a shared arrangement, with Claude working alongside human agents to provide fast, accurate, policy-compliant support at scale, 24/7 and in any language. Routine cases are where Claude takes the whole job. Timothy Addison, Engineering Org Chief of Staff at StubHub, said, "Claude handles the full customer journey for routine cases, from inquiry to resolution." Addison also said Claude had fundamentally changed how StubHub views customer service, which was "becoming a core part of our product experience that enhances customer satisfaction."